The Compliance API can read chat content, files, and project attachments, and it can delete chats, files, and projects on demand. These operations require a Compliance Access Key that carries the relevant scope. They serve Claude Enterprise data only: the chats, files, and projects held in claude.ai organizations.